**Q: Claude Code says Code Mode `it isn't open to your account yet`. Is my account on some waitlist?**

Check your version first. Code Mode, the experimental feature in which Claude writes JavaScript that makes several tool calls in one step, requires Claude Code v2.1.323 or later, on either release channel. An older version starts without Code Mode, and it may or may not show the reason `it isn't open to your account yet`. An outdated install can therefore produce that message or no such message. Run `claude --version` to see what you have and `claude update` if it is too old. Some setups, such as a cloud provider, need a later version than v2.1.323.